The team behind a customer-support chatbot tracks the end dates of its Claude credentials in a shared calendar, and the entries are often out of date. A developer wants a weekly report built from the real dates.

The Claude Admin API already reports them. Every API key that it returns includes `expires_at`, the time at which the key expires. For a key without an expiration, the field is `null`, so the report has to treat an empty value as "no expiration" and not try to parse it as a time. With the Python SDK, the developer lists the keys of the Claude Console organization and separates the two cases:

```python
import anthropic

client = anthropic.Anthropic()

for api_key in client.organization.api_keys.list(limit=10, status="active"):
    if api_key.expires_at is None:
        print(f"{api_key.name}: no expiration")
    else:
        print(f"{api_key.name}: expires {api_key.expires_at}")
```